**Why Claude Code may use a profile prefix you didn't prefer**

A model on Amazon Bedrock can end up on an inference profile whose prefix differs from the one your region or `ANTHROPIC_BEDROCK_REGION_PREFIX` indicates. Claude Code looks for a profile under the preferred prefix first and, finding none, accepts any profile that matches the model. Where nothing matches, it attaches the preferred prefix to the built-in model ID and doesn't verify availability at that point; the session's default models are still tested by the startup model checks. This three-step resolution order holds when Claude Code is able to list your account's inference profiles.